Cleaner handoffs, and protection when someone questions a modified model, both come from having a record of what changed. Once Claude has extended a spreadsheet, the user can prompt it with: "Can you create a summary of every change made to this file? List what was added, what formulas were extended, and what assumptions I should call out as new." Claude Academy suggests this follow-up as a way to create a changelog.